# Decision guide: which Analytics Agent skill fits the request

Atlan's Analytics Agent plugin for Claude builds an agent that answers data questions. It ships with six skills: `analytics-demo`, `analytics-build`, `analytics-ask`, `analytics-toolkit`, `eval-generation` and `accuracy-check`. The last two concern testing. This guide sorts requests among the other four.

**You want to try or learn Analytics Agent.** The skill for this is `analytics-demo`, which guides a demo that has sample data, metrics and dashboards. The same skill applies when you resume a demo, or when a setup error has paused a sample and you need to recover it.

**You want metrics on your own data.** Choose `analytics-build`. It sets up metrics, resumes that work or hands it off, and it deals with metrics in the `.atlan-analytics/` folder. Requests about a metric's details, its SQL or its checks belong here, as do requests about what is ready, about saving and about a new workspace.

**You want an answer from the data.** Totals, rates, trends, breakdowns and follow-ups go to `analytics-ask`. It draws on metrics and saved queries in Atlan Trident, or on a setup kept on the local machine. It is not for setup.

**You are wondering about the toolkit.** The `analytics-toolkit` skill is the Analytics Toolkit, a set of shared commands that cover a job's state, questions, sources, metrics and chips. It comes into use when another Analytics Agent skill says to run one of those commands, and it is not meant for a request on its own.